Versioning of Anthropic's zero data retention (ZDR) eligibility list turns every change into something a Claude Platform company can spot by ID. Whenever Anthropic adds or removes companies, the result is a new version. To check for one, send again the first request used to download the list with the API, and compare the ID with the one you have on hand. A different ID means you download the new file and use it for end customers, your own customers, who have no eligibility mark yet.